**A lockdown key that disconnected the console**

An MDM engineer at an insurance broker maintains a small Claude Desktop profile containing only app-behavior keys, while everything else comes from the Enterprise Admin Console. Hoping to tighten things, she adds `deploymentMode`. Afterward, changes made in the console no longer reach the devices.

On a device that uses the admin console, adding `forceLoginOrgUUID`, `deploymentMode` or `disableDeploymentModeChooser` to a managed profile that sets only app-behavior keys changes which settings apply. The effect is strongest for the last two. With `deploymentMode` set to `3p` or `1p`, or `disableDeploymentModeChooser` set to `true`, the profile becomes the device's whole configuration and the device stops using the admin console.

If her aim was to keep users from dismissing the **Switch and restart** prompt, she should have left the profile as it was and required users to switch to the organization.